**`castToError`, `isAbortError` and `loggerFor`**

`castToError`, `isAbortError` and `loggerFor` are three utilities that the CLAUDE.md of anthropic-sdk-typescript tells contributors to use. `castToError` formats caught values; the accepted alternative is this expression, while `(e as Error).message` is ruled out:

```ts
e instanceof Error ? e.message : String(e)
```

`isAbortError(err)`, from `src/internal/errors.ts`, detects an abort and is used in place of `instanceof`. `loggerFor(client)` gives the client's logger, which is the channel for logging instead of `console`.